Jun is writing an alert for his company's Claude Enterprise organization. It should fire whenever someone adds or lifts a phone block on a custom role, and say which kind of block it was.

On Enterprise plans, changes to a role's mobile app restriction are recorded in two places:

| Where | Added | Removed |
|---|---|---|
| Audit log | `org_role_permission_added` | `org_role_permission_removed` |
| Compliance API | `rbac_role_permission_added` | `rbac_role_permission_removed` |

In both places, the `action` field of these events shows the restriction. Block unmanaged apps appears as `taint_public_mobile_apps_blocked`. Block all mobile apps appears as both that value and `taint_managed_mobile_apps_blocked`.

Because the first value shows up for both options, Jun's alert tells them apart by looking for `taint_managed_mobile_apps_blocked`. The alert can't report on users hitting the block, since individual blocked attempts aren't logged.